**Comparison: AI agent use by company size**

The 2026 State of AI Agents Report from Anthropic breaks its survey results into three segments: startups and small and mid-sized businesses (SMBs), mid-market companies, and enterprises. SDLC stands for software development lifecycle.

| Measure | Startups & SMBs | Mid-market | Enterprises |
|---|---|---|---|
| Multi-step agent workflows | 53% | 55% | 62% |
| Cross-functional or end-to-end agents | 13% | 15% | 20% |
| Autonomous agents with limited human oversight | 8% | 12% | 15% |
| Coding agents across the SDLC | 73% | 86% | 91% |
| No AI agents at all | 27% | 15% | 9% |
| Time gains in code generation | 40% | 63% | 62% |
| Time gains in codebase navigation | 35% | 53% | 56% |
| Hybrid of buying and building agents | 33% | 47% | 54% |
| Building their own agents | 25% | 20% | 18% |

Enterprises were ahead on all three workflow measures and on coding agent use. Across all sizes, 14% of organizations said they used no AI agents, coding or otherwise, and that answer was three times as common at startups and SMBs as at enterprises.

Startups and SMBs reported time gains from coding agents less often than larger organizations in every development activity surveyed. Enterprises did not lead in all of them, since mid-market companies were one point ahead in code generation.

Sourcing also varied with size. The hybrid approach, chosen by 47% of organizations overall, became more common as companies grew. Building their own agents with APIs or developer toolkits (20% overall) was most common at startups and SMBs, and 21% of all organizations relied on off-the-shelf agents.